A Claude API request whose `tool_choice` has the type `tool` or the type `any` counts as having a forced tool choice under the rules that decide which form a fallback credit retry (beta) takes after a refusal. Those rules use a similar shorthand for formats. A request that sets `output_config.format` is covered by every rule that mentions `output_format`.